"Unknowns," in the claude.com article "A field guide to Claude Fable 5" (July 6, 2026), are the difference between the map and the territory. The author's map is a representation of the work to be done: the prompts, skills and context handed to Claude. The territory is where the work needs to happen, meaning the codebase, the real world and its actual constraints. According to the author, when Claude runs into an unknown it has to decide using its best guess of what the user wants, and the more work being done, the more unknowns it might meet.